**`region:` or `awsRegion:`?**

*Copied my Vertex setup over to Bedrock in PHP and kept `region:`. A reviewer flagged it. Aren't they the same argument?*

The reviewer is right. Anthropic's PHP SDK names the region argument differently for the two cloud clients. The constructor of `MantleClient`, for Amazon Bedrock, takes `awsRegion:`. `Vertex\Client::fromEnvironment()`, for Google Vertex AI, takes `region:` together with `projectId:`.

```php
use Anthropic\Bedrock\MantleClient;
use Anthropic\Vertex;

$bedrock = new MantleClient(awsRegion: 'us-east-1');

$vertex = Vertex\Client::fromEnvironment(
    region: 'global',
    projectId: 'my-project-id',
);
```

These are PHP named arguments, so the spelling has to match each client. Check the value as well when copying: `'us-east-1'` is the Bedrock example and `'global'` is the Vertex AI one.